Device Flow, Zoom's OAuth flow for devices without browsers, requires polling. The zoom-oauth skill in the partner-built Zoom plugin (anthropics/knowledge-work-plugins) says to poll at the interval returned by `/devicecode`, which is usually 5 seconds. While polling, the app has to handle three responses: `authorization_pending`, `slow_down` and `expired_token`. The skill's `examples/device-flow.md` page holds a polling implementation.